**Questions and answers on tool-input streaming in the Claude API**

*What does the API do with tool input on a stream when nothing is configured?*
It holds each parameter back, validates it, and only then emits `input_json_delta` events, the events that carry pieces of the input. With a tiny input like `{"location": "Paris"}` the wait is invisible. With a document, a code block or a file body, the client sees nothing of the parameter until generation of it finishes. At 20K tokens the silence lasts multiple minutes.

*Does `eager_input_streaming: true` introduce new event types?*
No. This tool setting removes the buffering, and the stream still runs `content_block_start`, then N `input_json_delta` events, then `content_block_stop`. What changes is when the events arrive and whether the input has been validated.

*Can it be combined with `strict: true`?*
On Claude Opus 5.6 and Claude Sonnet 5.6, a tool with both settings is still checked. Its input may therefore be delivered all at once at the end.

*Can it speed up `web_search` or `code_execution`?*
Those are server tools, as is `mcp_toolset`, and `eager_input_streaming` is not a valid field on server tools. It belongs on user-defined tools.

*What happens on a request that is not streamed?*
The field is ignored, so it should not be set.

*Is there a streamed request with user-defined tools where it should stay off?*
Yes. A client with no way to handle invalid JSON should not enable it.